`400` `bundle_on_call` from the Claude Tag API (beta, Claude Enterprise organizations only) tells you that the request tried to change the contents of the on-call Bundle. Contents means instructions, repositories, plugins, credentials, and domain entries. The on-call Bundle is the one that claude.ai attaches as part of an on-call setup, and the API can still list it and read it.